`allow` and `ask` are the `evaluated_permission` values that can lead a Claude Managed Agents (beta) client to run a custom tool announced by `agent.custom_tool_use`. With `allow`, run it. With `ask`, first send a `user.tool_confirmation` whose `tool_use_id` is the event's `id` and whose `result` is `"allow"` or `"deny"`. Run the tool and send `user.custom_tool_result` only after approving. Any other value means the tool stays unrun. In this Python code, `approved_by_user` is your own function.

```python
match event.evaluated_permission:
    case "allow":
        allowed = True
    case "ask":
        allowed = approved_by_user(event.name, event.input)
        client.beta.sessions.events.send(
            session_id,
            events=[
                {
                    "type": "user.tool_confirmation",
                    "tool_use_id": event.id,
                    "result": "allow" if allowed else "deny",
                },
            ],
        )
    case _:
        allowed = False
```